To unit-test a paint retailer's color-advice search offline, a developer wants a fake HTTP reply shaped like the real one from the service that vectorizes product blurbs.

That service is the Atlas Embedding and Reranking API, which serves models from Voyage AI by MongoDB, a third-party provider covered in Claude Platform's embeddings guide. It returns embeddings, vectors representing the meaning of text, together with token usage in one JSON object. For two inputs, with the arrays shortened:

```json
{
  "object": "list",
  "data": [
    {"object": "embedding", "embedding": [-0.013131560757756233, 0.019828535616397858], "index": 0},
    {"object": "embedding", "embedding": [-0.0069352793507277966, 0.020878976210951805], "index": 1}
  ],
  "model": "voyage-4",
  "usage": {"total_tokens": 10}
}
```

The fake needs four top-level fields: `object` set to `"list"`, `data`, `model` and `usage`, which contains `total_tokens`. Every `data` item carries `"object": "embedding"`, the float array in `embedding`, and an `index`, which is 0 for the first input and 1 for the second.